A data source in the Anthropic Terraform provider moves out of beta with two edits to the configuration: change its type to the one without `beta_`, and remove `betas`. The `betas` attribute holds values that are sent in the `anthropic-beta` header. The procedure is shorter than the one for a resource, which also involves adding a `moved` block so that Terraform doesn't try to destroy and recreate it.